**`RequestOptions.builder().timeout(...)` as a second argument in Java**

`RequestOptions.builder()` creates the options object that follows the request parameters in an Anthropic Java SDK call. Setting `timeout` on it gives that one Claude API request its own time limit. The class is in `com.anthropic.core`. Non-streaming requests otherwise default to 10 minutes, or to the value configured on the client builder.

```java
MessageCreateParams params = MessageCreateParams.builder()
    .maxTokens(1024L)
    .addUserMessage("Hello, Claude")
    .model(Model.CLAUDE_OPUS_5_6)
    .build();

Message message = client
    .messages()
    .create(params, RequestOptions.builder()
        .timeout(Duration.ofSeconds(30))
        .build());
```